Tomás starts a grocery order with an assistant on his laptop, closes the lid, and opens the same conversation on his phone during the commute. He expects the half-filled order to be there, and the shop's developer wants that without writing reconnection logic.

Explicit state handles in the Model Context Protocol (MCP) provide this. A handle is a server-minted ID, such as the `basket_id` returned by `create_basket()`. According to SEP-2567 (created 2026-03-11, status Final), handles appear in tool results and are therefore part of the chat transcript. Any client that persists its chats, which is most of them, persists the handles automatically. Reopening the conversation after an app restart, a page reload, or on another device puts the handle back in front of the model with no additional resumption machinery. The basket itself must still be within the server's expiry policy.